# Code review: a restart script for self-hosted Claude Managed Agents

A developer submitted this Bash script to restart the Docker Compose development stack of self-hosted Claude Managed Agents. It runs from the release's `compose` directory.

```bash
rm .env
(umask 077; set -C; cat > .env) <<EOF
CMA_PG_USER=cma_server
CMA_PG_PASSWORD=$(openssl rand -hex 32)
ANTHROPIC_API_KEY=sk-ant-...
CMA_SERVER__API_KEY=$(openssl rand -hex 32)
CMA_STORE__CREDENTIALS_ENCRYPTION_KEY=$(openssl rand -base64 32)
EOF
export ANTHROPIC_BASE_URL=http://127.0.0.1:8400
export ANTHROPIC_API_KEY=$(grep '^CMA_SERVER__API_KEY=' .env | cut -d= -f2)
docker compose up --build -d
```

**Don't delete `.env`.** Compose reads the stack's secrets from this file, beside `docker-compose.yml`. The five-line block is the right way to create it, but only when no file exists yet. A `.env` from a previous run should stay. Remove both the `rm` and the block from a restart script. When you do create the file, `sk-ant-...` has to be replaced with a Claude API key.

**The exports leak into the server.** The two variables are correct for the `ant` CLI, which uses them to call your server and falls back to the hosted service when they're absent. Here, however, `docker compose up` runs in the same shell, so Compose hands them to the server, and the server calls itself instead of the Claude API. Strip them, along with `ANTHROPIC_AUTH_TOKEN`, from every Compose command.

**Nothing shows that the server started.** Follow its log until `msg="cma-server listening"` is printed, then press Ctrl+C.

Revised Compose commands:

```bash
env -u ANTHROPIC_BASE_URL -u ANTHROPIC_API_KEY -u ANTHROPIC_AUTH_TOKEN \
  docker compose up --build -d
env -u ANTHROPIC_BASE_URL -u ANTHROPIC_API_KEY -u ANTHROPIC_AUTH_TOKEN \
  docker compose logs -f cma-server
```